**Troubleshooting: Anthropic hasn't counted your response file**

*Symptom.* Your team uses Enterprise Frontier Safeguards (beta) and wrote a response file, the JSON report of its findings that answers a Safety Case without the Safety Cases API. A day later, the Safety Case file still shows `status.type` as `open`. No error arrived, because Anthropic doesn't report invalid files.

*Check the location.* The path must be `review-responses/<case_id>.json`, or `<organization ID>/review-responses/<case_id>.json` in Google Cloud Storage. The name uses the Safety Case's `rvc_` ID and matches the `case_id` field.

*Check the bytes.* A file saved by Windows PowerShell 5.1 carries a byte order mark, which invalidates it, so Anthropic treats it as no response. The file must also be plain JSON, no larger than 256 kB, with no key appearing twice.

*Check the encryption.* The object has to use the bucket's default encryption.

*Check the shape.* Compare your file with this valid one:

```json
{"schema_version": 1, "case_id": "rvc_01Hq3Zt8KpWv5NcR2yLbXs7D", "submitted_at": "2026-11-25T16:02:10Z", "determination": "violation", "policy_categories": ["cyber"], "verdicts": [{"item_id": "msg_01XFDUDYJgAACzvnptvVoYEL", "determination": "violation", "policy_category": "cyber"}]}
```

*Check for bucket changes.* If someone changed or removed the workspace's safety data bucket or Case bucket while the Safety Case was open, Anthropic might not read the file. The safe order is to respond to open Safety Cases, wait for them to close, and only then change or remove the bucket.

*Fix.* Replace the file with a corrected one. Replacement is allowed until Anthropic reads a valid response. That first valid response is the one that counts and can't be changed, so review the determination as well as the format.